**Editing a message after a dropped response: change one block only**

Suppose `max_tokens` cut off a Claude Messages API response in the middle of a tool call, and your application dropped the response. Your previous `user` message ends `messages` again, so a newly arrived result of an async tool call (one first answered with `status: "running"`) goes into that message. Touch only that call's `tool_result`, adding it or replacing it, and leave the neighboring blocks alone. One block may look obsolete once the real outcome is present, but it still tells Claude how the wait finished: the answer to the wait tool call. Keep it.